**Q: My PDF skill's description clearly covers PDFs, yet "read this PDF" didn't trigger it. Is the description broken?**

Not necessarily. With Agent Skills, agents typically consult a skill only when a task calls for knowledge or capabilities beyond what they can handle alone. A simple, one-step request like "read this PDF" is something the agent can handle with basic tools, so it may skip your PDF skill even when the description matches perfectly.

A well-written `description` can make the difference on tasks that involve specialized knowledge. An unfamiliar API, a domain-specific workflow and an uncommon format are all examples. A miss on a trivial request therefore tells you little about your wording, while tasks that need specialized knowledge are where the wording counts.